Files from a Claude Desktop SSH session on a Linux or macOS remote machine aren't confined to one folder, because Claude Code and any programs it launches can write in other locations. Temporary files, for instance, can go to `~/.ccd/t/`. Some locations in the login user's home directory have known contents. Session transcripts and other Claude Code data are kept in `~/.claude/` and `~/.claude.json`, while files attached to messages are stored in `~/.claude/uploads/`.